IDs that begin with `mcpsrv_` identify Connectors, the remote MCP servers that a Claude Enterprise organization has added. When fetching one with the Get Connector endpoint of the Claude API, that ID goes into the URL path as the string parameter `connector_id`, at the end of `GET /v1/organizations/connectors/{connector_id}`. The Connectors API that contains this endpoint is in beta and restricted to Claude Enterprise, with no access for organizations that have HIPAA readiness enabled or for Claude Platform (Claude Console) organizations.